**Workers that quit because they can't find Docker**

A researcher is building an agent that plots weather-station readings. On her machine, the Docker daemon's socket lives at a path that her self-hosted Claude Managed Agents setup doesn't use. The agent replies to her, but its tool calls never finish.

In the Docker Compose stack, workers run each session in a sandbox container. A worker that can't reach the Docker daemon's socket exits, and its message names the variable `CMA_DOCKER_SOCKET`. She finds that message in the workers' log:

```bash
docker compose logs sandbox
```

To fix it, she sets `CMA_DOCKER_SOCKET` in the stack's `.env` file to her daemon's socket path. She then applies the change from the terminal that she keeps for Compose commands, not the one configured for the `ant` CLI:

```bash
docker compose up -d
```